If Claude skips part of what was requested, or stops a long job while it is still incomplete, it may be working less thoroughly than the task requires. These are the signs in Claude Chat and Cowork that the effort setting is too low. Raise the level, repeat the request and check the second response against the original instructions.